**`allowed_callers` and the code execution tool**

`allowed_callers` marks a custom tool on the Claude API as callable from the code execution tool. Setting it to `["code_execution_20260120"]` and adding that code execution tool to `tools` enables programmatic tool calling, where the model writes a script that makes the tool calls. In this Python example, `LIST_CLAIMS` is an ordinary tool definition, shortened here.

```python
LIST_CLAIMS = {
    "name": "list_paid_claims",
    "description": "One page of the claims paid in a state on one year's losses.",
    "input_schema": {
        "type": "object",
        "properties": {
            "state": {"type": "string", "description": "Two letters"},
            "year": {"type": "integer"},
            "cursor": {"type": "string"},
        },
        "required": ["state", "year"],
    },
}
tools = [
    {"type": "code_execution_20260120", "name": "code_execution"},
    LIST_CLAIMS | {"allowed_callers": ["code_execution_20260120"]},
]
```